To connect a user known as `usr_abc123` in your own records with stored third-party credentials in Claude Managed Agents (beta), tag a new vault with that ID. The tag is optional. This Python SDK call does it and yields an ID such as "vlt_01ABC..." in `vault.id`:

```python
vault = client.beta.vaults.create(display_name="Alice", metadata={"external_user_id": "usr_abc123"})
```

The method is `client.beta.vaults.create`. Keep in mind that every API key with access to the workspace is able to reference the resulting vault when it creates a session; deleting the credential, or the entire vault, is the way to cut that access off.